A spend-limit row can be tied to a user or to a scoped API key. A user is described by a tagged `user_id` plus `email_address`, `name` and `deleted`, grouped under `user_actor`; a key is described by `scoped_api_key_id` under `scoped_api_key_actor`. In the Anthropic Terraform provider, either form is found in the `actor` attribute of each entry in the `items` list of `anthropic_effective_spend_limits`.

```hcl
data "anthropic_effective_spend_limits" "report" {}

output "row_user_ids" {
  value = [for r in data.anthropic_effective_spend_limits.report.items : try(r.actor.user_actor.user_id, null)]
}
```